Two launchers exist side by side at a moving company's quote-building service, and only one filters the jobs that it receives. A new hire wonders whether the other has a bug.

Both pull work items from a self-hosted Claude Managed Agents environment, where an item is not always a session. The first launcher starts containers directly, so it has to skip the other kinds itself (Python SDK):

```python
if work.data.type != "session":
    continue
```

The second launcher passes every claimed item to `handle_item()`, the SDK worker method that serves one already-claimed item. That method has the check built in: it ignores and force-stops non-session items. The missing filter is therefore correct, and the same holds for `handleItem()` in TypeScript and `HandleItem()` in Go. The explicit test matters only in code that dispatches containers on its own.